**Lookup tools in the Sentry connector**

The Sentry connector for Claude includes nine lookup tools whose names start with `find_`. They are `find_organizations`, `find_teams`, `find_projects`, `find_issues`, `find_releases`, `find_tags`, `find_errors`, `find_transactions` and `find_dsns`. Alongside them, its Claude marketplace listing shows `whoami`, `get_issue_details` and `get_event_attachment`. These twelve are part of the 20 tools that the connector lists in total.